**A thread in my Claude Code project hit my plan's limit overnight. Do I need to restart it by hand?**

By default, no. In Projects (public beta), a thread, meaning the session Claude starts for one task, waits when it stops at your plan's usage limit and continues on its own once the limit resets. The work it does after that counts against your next usage window.

This behavior comes from **Continue threads automatically when usage limits reset** in the General section of **Project settings**, which is on by default. If you need more usage than your plan includes, you can add usage credits to your subscription.